"AI Fluency for pK-12 Train the Trainer" is a Claude Academy course that prepares pK–12 educators to lead AI fluency training for their colleagues. It equips them with a workshop kit that is ready to run and is grounded in the 4D Framework. The course also aims to stay true to educators' mission and values. It belongs to the Claude for K-12 collection.